**100 a year or 10,000 a year**

Annual volumes of 100 and 10,000 draw very different prices from suppliers. Given a quantity with no volume context, a supplier prices defensively, and the plant pays for that pessimism on every part. The demand picture that prevents this combines usage history from the ERP (enterprise resource planning system) over a declared window, open demand now on the books, and an annual forecast or estimate marked as a forecast. `bid-comparability.md`, in the supplier-quote-request skill of the Claude for Manufacturing plugin, sets out these inputs.